**From Prioritization to Discover and Design in Anthropic's Agent Playbook**

Anthropic's forward deployed engineering (FDE) team takes enterprise agents from idea to production through five phases and 13 steps, set out in a Notes from the Field article by Abby Sticha dated December 7, 2026. The first phase tests each candidate at two checkpoints: whether the work is agent-shaped and whether it is ready to build. A candidate that is agent-shaped but unready is routed to Delay, with a short list of what needs to change. One that clears both checkpoints receives a dedicated team and enters Phase 2, Discover and design.

Phase 2 has four steps: 02 Discover the use case, 03 Design the agent architecture, 04 Design the agent platform, and 05 Design the acceptance criteria. Discovery and design run together because each sharpens the other.

Discovery starts from a constraint. In most enterprises, the FDE team says, knowledge of how the work is done is unwritten or often out of date, and it sits with time-constrained people. The work moves fastest with well-defined standard operating procedures, clearly articulated edge cases, one business DRI (the person who settles conflicting information), subject matter experts with dedicated review time, and recordings of the sessions for Claude to analyze.

The platform designed in Step 04 has three parts: the MCP servers that connect the agent to company systems, the runtime the agent runs in, and the supporting infrastructure around them. On a first build the team typically designs these alongside the use case, since they are hard to get right in the abstract. Later agents in the same business unit should build on that platform rather than redesign it.